A consultant keeps one personal Claude Code skill in `~/.claude/skills/` and uses it across many client repositories. Each repository has its own helper script at `.claude/hooks/helper.sh`, and she wants the skill to call the copy that belongs to the project she is in. So far she has edited the path by hand for every client.

The `${CLAUDE_PROJECT_DIR}` variable removes that chore. In a Claude Code skill it references project-local scripts or files, independent of where the skill itself is installed:

```yaml
---
name: project-helper
description: Run this project's helper script
---

Run `${CLAUDE_PROJECT_DIR}/.claude/hooks/helper.sh` and report the output.
```

The value is usually the directory the session started in, so she launches Claude Code from the client repository. For a file bundled with the skill itself, she would use `${CLAUDE_SKILL_DIR}`, the directory holding the skill's `SKILL.md`.